The qpdf command-line tool removes the password from an encrypted PDF when it is given that password. Anthropic's pdf skill, kept in the GitHub repository anthropics/skills, shows the password supplied through `--password`, followed by the `--decrypt` flag, the encrypted input file and the name of the decrypted output file.

```bash
qpdf --password=mypassword --decrypt encrypted.pdf decrypted.pdf
```